A request without `thread` that carries the full conversation is one fallback when threshold compaction (beta) on a Claude API message thread returns no summary. It accepts `instructions`, which the thread form of the `compact_20260112` edit does not allow. It also keeps any async tool call that is still running. When a call is running and `stop_reason` is `"refusal"`, this is the option to take.